Human judgment and oversight remain valuable however capable an AI system is. The AI Fluency framework, as taught in Claude Academy's AI Fluency Framework Foundations course, holds that this applies even to the most advanced systems. People supply that judgment by evaluating output quality, the AI's approach and its behavior, which the framework names Product Discernment, Process Discernment and Performance Discernment. In combination, the three help keep thoughtful human judgment guiding the collaboration.